**One MCP server for every project on your machine**

Adding the same Model Context Protocol (MCP) server to each project separately is unnecessary in Claude Code. A single command can register it so that it loads in all your projects while remaining yours alone, with teammates not receiving it:

```bash
claude mcp add --transport http hubspot --scope user https://mcp.hubspot.com/anthropic
```

The definition goes into `~/.claude.json`. The scope chosen by `--scope user` is called user scope.